Value delivered, rather than machinery built, is what the opening of an Anthropic Cookbook notebook should concentrate on. The expected shape is one or two sentences on the problem, one or two on why it matters, and a bulleted list of two to four learning objectives, which are Terminal Learning Objectives (TLOs) or Enabling Learning Objectives (ELOs). An author may add a single sentence about broader applications but does not have to. These are the Introduction items on the checklist of the cookbook-audit skill in anthropics/claude-cookbooks.